# Design note: adding a model versus pinning an alias in the Claude Code `/model` picker

Claude Code's `/model` picker lists the models that a session can select. Environment variables offer two ways to get a particular model ID into it, and they differ in what happens to the built-in aliases, the short names such as `fable`.

**Adding an entry.** `ANTHROPIC_CUSTOM_MODEL_OPTION` creates an extra row for a model ID. It suits a non-standard or gateway-specific model that should be selectable while every built-in alias keeps its meaning. Its companion, `ANTHROPIC_CUSTOM_MODEL_OPTION_SUPPORTED_CAPABILITIES`, is a comma-separated list of what the model supports, such as `effort,thinking`.

**Pinning an alias.** `ANTHROPIC_DEFAULT_FABLE_MODEL` changes which ID the `fable` alias resolves to. On third-party providers, it also names the ID that Claude Code treats as a Fable model for automatic model fallback.

Both kinds of row can carry a display name and a description:

| Row | Variable | Shown when the variable is unset |
| :- | :- | :- |
| Custom entry | `ANTHROPIC_CUSTOM_MODEL_OPTION_NAME` | Model's name if the ID is recognized, otherwise the ID |
| Custom entry | `ANTHROPIC_CUSTOM_MODEL_OPTION_DESCRIPTION` | `Custom model (<model-id>)` |
| Pinned Fable | `ANTHROPIC_DEFAULT_FABLE_MODEL_NAME` | Model's name if the pinned ID is recognized, otherwise the pinned ID |
| Pinned Fable | `ANTHROPIC_DEFAULT_FABLE_MODEL_DESCRIPTION` | Default text that begins `Custom Fable model` |

The name fallback follows the same logic in both cases. An ID that Claude Code doesn't recognize appears in the picker verbatim, so a team with unrecognized gateway IDs sets the name variables to get readable rows.